A developer moving a legal-research assistant into an AWS account needs answers that point back to passages, replies in a fixed data shape, and a cheaper way to resend the same long brief. Before rewriting anything, she wants to know what survives the move.

Claude in Amazon Bedrock, on its `bedrock-mantle` endpoint, serves the Messages API at `/anthropic/v1/messages`. That endpoint supports citations, structured outputs, prompt caching and thinking, so her three needs are covered. Resumable Messages is supported there too, in beta. The request keeps the Messages API shape used on the Claude API, and the model ID gains an `anthropic.` prefix. In the Ruby SDK:

```ruby
require "anthropic"

client = Anthropic::BedrockMantleClient.new(aws_region: "us-east-1")

message = client.messages.create(
  model: "anthropic.claude-opus-5-5",
  max_tokens: 1024,
  messages: [{role: "user", content: "Hello, Claude"}]
)
```